During a lunchtime demo of a knitting-pattern editor, where Claude corrects stitch counts directly in pattern files, a curious colleague asked how the file-editing piece is classed for data retention. The developer had never looked it up.

The piece in question is Claude Platform's text editor tool, supplied in Messages API requests as `str_replace_based_edit_tool`. It is eligible for zero data retention (ZDR). It is a client-side tool run in the developer's environment: Claude asks to view or change a pattern file, and the editor's own code opens it, edits it and sends the result back.

The eligibility has an exception: restrictions apply to Covered Models. An accurate reply to the colleague therefore has two parts, that the tool is ZDR-eligible, and that she should check whether the model named in her requests is a Covered Model.